A beekeeping journal app asks Claude to summarize hive inspections. Its Ruby developer wants readable snapshots of responses for debugging and has begun writing a serializer, a field-by-field comparison method and a custom printer.

All three already exist in the Anthropic Ruby SDK. Each parameter and response object inherits from `Anthropic::Internal::Type::BaseModel`, which supplies the helpers `#to_h`, `#deep_to_h`, `#to_json` and `#to_yaml`, among others. Instances pretty-print, and so do the classes themselves. Equality is structural, so `==` returns true for two responses that hold the same values.

```ruby
anthropic = Anthropic::Client.new
message = anthropic.messages.create(
  max_tokens: 1024,
  messages: [{role: "user", content: "Summarize this hive inspection"}],
  model: Anthropic::Model::CLAUDE_OPUS_5_6
)

File.write("snapshot.yml", message.to_yaml)
pp message
pp message.class
```

The snapshot comes from `#to_yaml`, the console view from pretty-printing, and a plain `==` replaces the hand-written comparison method.